**How to treat `claude-lock.json` after a sync (Claude Managed Agents)**

`claude-lock.json` is the lockfile where the IDs of agents and environments land once `ant apply` has synced their definition files to Claude Managed Agents. Entries are keyed by the path that the plan printed, so an agent's ID is found at `resources["./agents/<name>.md"].id`. The lockfile belongs beside the definition files, and in a repository both should be committed. If it is missing, the next `ant apply` creates duplicates.